The `/claude-api managed-agents-onboard` command is entered in Claude Code, and it lets Claude Code set up an agent for Claude Managed Agents on your behalf.

```text
/claude-api managed-agents-onboard
```

Claude Managed Agents is Anthropic's beta offering for autonomous agents. In it, an agent means the model, system prompt, tools, MCP servers and skills taken together.